**Looking back versus watching live**

Reviewing two weeks of Claude API token use by model, or exporting a month of costs for chargeback, is historical analysis, and that purpose matches Anthropic's Usage & Cost Admin API with its `usage_report/messages` and `cost_report` endpoints. A display that must follow usage or spending moment by moment is a poor match, because real-time monitoring lies outside what this API is designed to do.